**Q: I want to override limits for one workspace and need a `rate_limit_id`. Entries from the Claude API's `GET /v1/organizations/rate_limits` have two ids. I figured it's `group.id`, right?**

It's the other one. Pass the entry's top-level `id` as `rate_limit_id` when you set a workspace's overrides for that group. The top-level `id` identifies the rate-limit entry itself, while `group.id` identifies the rate-limit group that the entry's limits apply to. The entry `id` is stable within your organization, so you can store it and reuse it there. It differs between organizations, though, so a value taken from one organization is not the value for another. If you manage several organizations, list the rate limits in each and read the `id` from that organization's response.